# Exercise: four action logs from a Claude desktop agent

An agent built on the computer use tool (`computer_toolset_20260801`, Claude API) lets Claude operate a desktop through screenshots, mouse and keyboard, while your application runs each action. The Python application in this exercise records the type, parameters and result of every action for troubleshooting:

```python
import logging

def log_action(action_type, params, result):
    logging.info(f"Action: {action_type}, Params: {params}, Result: {result}")
```

Name the likely cause for each pattern before reading the answer.

**Log A.** The screen is 2560x1440, screenshots are sent at 1280x720, and every click lands above and to the left of its target.

*Answer:* Claude's coordinates are in the pixel space of the screenshot, and the code applies them unscaled. Multiply by screen size over screenshot size, here 2, so `[640, 360]` becomes 1280, 720. On a macOS Retina display, the 2x device pixel ratio also has to be accounted for.

**Log B.** The prompt says "press Save", the window has two similar Save buttons, and the click hits the other one.

*Answer:* The instruction is ambiguous and look-alike elements sit nearby. Describe position, in the style of "the blue Submit button in the bottom-right", and split the interaction into smaller steps.

**Log C.** Screenshots are very small, and accuracy is poor throughout the run.

*Answer:* The resolution is probably too low. Use 1280x720 as a baseline.

**Log D.** A click opens a dialog, but the next action runs before the dialog appears.

*Answer:* Some applications need time to respond. Follow `click_at(x, y)` with a short pause such as `time.sleep(0.5)`. The same layer should check that actions are safe and valid before running them, for example by rejecting a `left_click` unless `0 <= x < display_width and 0 <= y < display_height`.